A two-person team is building a recipe-planning app with an agent that assembles weekly menus. Their infrastructure lives on AWS, and before writing any integration code they want to know whether Anthropic's agent-session product is available to them there and whether requests need a special flag.

Claude Managed Agents, which runs an agent's work inside a stateful resource called a session, is offered on two platforms: the Claude API and Claude Platform on AWS. Its status on both is beta. The team can therefore build on Claude Platform on AWS or call the Claude API directly, and they are working with a beta feature either way.

The beta is identified by this beta header value:

```
managed-agents-2026-04-01
```

Their Managed Agents requests use `managed-agents-2026-04-01` whichever of the two platforms they pick.